Suppose you have several unrelated tasks to run at once and don't want to juggle worktrees, or you need to understand a repository that isn't on your computer. You might also have a clearly specified task that you'd like to submit, leave alone, and review later. One Claude Code feature suits all three situations: it gives every task a separate session and branch, and it makes a fresh clone of the repository each time, so no local checkout is required. That feature is the cloud session.